**Q: My stream from the Anthropic TypeScript SDK failed partway through with an error event. It should carry an HTTP status like other API failures, shouldn't it?**

It won't. In `@anthropic-ai/sdk`, an error event in a stream throws a plain `APIError` with no status. The event arrives after a 200 response, so it never gets the class for a status or a code, and you tell such failures apart by the `error.type` in the event.

The wider design has two levels. A failure that comes from SDK- or API-specific logic throws `AnthropicError` or a subclass, which lets callers catch the SDK's failures in one place. A failure of the API itself is an `APIError` or a subclass of it.